Parent-child nesting is the way OpenTelemetry tracing for the Anthropic TypeScript SDK joins Claude API activity to an application's own traces. A span is one timed operation in a trace. If the SDK is called while one of your spans is active, three spans form a chain: your span is the parent of the SDK span, and the SDK span is the parent of the API span.

```typescript
// tracer comes from trace.getTracer("my-service")
await tracer.startActiveSpan("answer_question", async (span) => {
  try {
    await client.messages.create({
      model: "claude-opus-5-6",
      max_tokens: 1024,
      messages: [{ role: "user", content: "Hello, Claude" }],
    });
  } finally {
    span.end();
  }
});
```